**Avoiding broken Vertex sign-in while migrating from `oauth` in Claude Desktop**

Vertex AI sign-in failed on desktops older than v1.40609.0 when they received the new Google sign-in credential kind in nested JSON, because they discarded the Google client ID. Admins of third-party (3P) deployments using a self-hosted bootstrap server or a Setup JSON export therefore needed to stay on `oauth` until every machine reached v1.40609.0 (2026-08-27) or later. That older value had a deadline of October 7, 2026 (12:00 PM Pacific Time). Delivery through .reg files, .mobileconfig files or flat MDM keys had no such problem. The replacement setting was:

```
inferenceCredentialKind: "interactive"
```